**Q: Four `cache_control` markers on blocks plus the top-level one. OK with `thread`?**

No, that makes five. A Messages API request that has the `thread` field (message threads, the beta that keeps a conversation on the server, header `message-threads-2026-08-12`) can carry at most 4 `cache_control` breakpoints, and the top-level `cache_control` is one of the 4. With it set, three remain for blocks. A fifth breakpoint returns a 400 with `error_code` `thread_unsupported_request`, before the model runs, so no tokens are used and the thread is unchanged.

Count inherited ones as well: breakpoints that the create request put on `system` and `tools` count again on every continue request. Settle the layout before you create the thread, because a breakpoint can't be moved or removed once sent.